The `cold-start-interview` skill belongs to the litigation-legal plugin in Anthropic's claude-for-legal GitHub repository. It interviews a lawyer and writes a practice profile that captures risk calibration, dispute landscape and house style. At the close of setup, the skill tells Claude to say where the profile lives:

```
~/.claude/plugins/config/claude-for-legal/litigation-legal/CLAUDE.md
```

Claude is to describe it as "a plain text file you can read and edit directly" and to add that any answer the user gave can be changed.